Analytics Agent, a data-question plugin in the Claude marketplace, looks for the rule that the user's team already uses to calculate a number. It searches the team's dashboards, models and SQL files for that rule. Past queries are a further place it can look, but it searches them only if the user agrees.